Noor has a receiver for deployment notifications listening on a plain `http` address, and she plans to register it with a remote MCP server now and add a certificate later.

The order needs reversing. In the MCP Events Extension (SEP-3415, created 2026-10-05, status Final), webhook delivery means that the client registers a callback URL with `events/subscribe` and the server POSTs signed events to it. For those callbacks, `https` is a MUST, so the `delivery.url` she registers has to be an `https` URL.

The stated reason is that two things would otherwise transit in cleartext: the event payloads, and the `delivery.secret` carried in the subscribe request. The proposal also holds that no legitimate remote-server deployment lacks TLS in 2026.